An independent author has a novel coming out in three weeks. She needs posts that sound like her, a steady weekly rhythm, a push around the release date, and some way to keep up with readers' comments.

The `bolta` component of the Bolta for Social Media plugin, found in the Claude marketplace, covers that list. Its listing describes it as the part for running social media in Bolta. It drafts posts in the user's voice and helps set that voice up. It lets the user decide what waits for their yes, posts weekly with Bolta routines, and answers comments. For a launch or sale it runs campaigns of 1-4 weeks, so her three-week run-up to publication falls inside that range.